**Creating an action link on Google Cloud (Anthropic managed)**

*We reach Claude through Google Cloud, Anthropic managed. Our user profile enrollment links were prototyped against `api.anthropic.com`. Do I have to restructure the request?*

The address changes, while the body and version header stay the same. On Google Cloud (Anthropic managed), the beta Create Action URL endpoint, which creates a link to the Verification Portal for a profile's end customer, is hosted at `claude.googleapis.com`:

```bash
curl https://claude.googleapis.com/v1/projects/$ANTHROPIC_GOOGLE_CLOUD_PROJECT/locations/global/claudeOrganization/invoke/v1/user_profiles/$USER_PROFILE_ID/action_urls \
    -H 'Content-Type: application/json' \
    -H 'anthropic-version: 2026-10-21' \
    -H "Authorization: Bearer $(gcloud auth application-default print-access-token)" \
    -d '{
          "action": {
            "type": "enroll_end_user"
          }
        }'
```

The familiar `/v1/user_profiles/$USER_PROFILE_ID/action_urls` path follows a prefix that names your project. You keep `anthropic-version: 2026-10-21` and the `enroll_end_user` action, as on the Claude API. The bearer token here comes from `gcloud`.